**Q: I've supervised my clinic students informally so far. If I switch the legal-clinic plugin to a formal queue, their work comes to me before it reaches a client. Have I got that right?**

Yes. According to the customize skill in the legal-clinic plugin of anthropics/claude-for-legal, changing the supervision style from informal to a formal review queue activates `/supervisor-review-queue`. The skill's example explanation reads: "`/supervisor-review-queue` becomes active — student output will land there for supervisor sign-off before it goes to the client."

You make the switch by running `/legal-clinic:customize` and choosing the Supervision style section of the clinic profile. Under the formal style, that section specifies who reviews what before it goes out.